**Conclusion of the initiating-coverage skill's valuation reference**

The valuation-methodologies reference of the initiating-coverage skill, in the equity-research plugin of Anthropic's anthropics/financial-services repository, concludes that using all three of its valuation methods provides a robust framework for determining fair value. Discounted cash flow (DCF) provides intrinsic value based on fundamentals. Trading comps reflect current market valuation. Precedent transactions indicate M&A value and the control premium. The reference says the key is to understand the assumptions driving each method and to present a well-reasoned valuation range that considers multiple scenarios and methodologies.